**Sigma connector for Claude: which tools, how many?**

Ten. The Sigma connector, which lets you explore, search, and query Sigma data from the Claude interface, lists these tools in the Claude marketplace, in this order:

```
begin_session
describe
list_documents
query
search
screenshot
list_resources
read_resource
call_agent
build_workbook
```

Four of the names are single words: `describe`, `query`, `search`, and `screenshot`. The remaining six join two words with an underscore: `begin_session`, `list_documents`, `list_resources`, `read_resource`, `call_agent`, and `build_workbook`. Two begin with `list_`, namely `list_documents` and `list_resources`. All ten are written in lowercase.